Losing the sandboxes of every one of an agent's sessions is the lasting cost of stopping a flagged Claude Managed Agents agent before repairing it, as they do not return when the agent is resumed. In exchange, the running sessions all stop and no new session can begin while the risk detection fix is under way. The control that does this is **Pause agent**.